The lone IT person at a furniture maker keeps getting tickets about add-ons that employees set up in Claude Desktop themselves. He wonders who switched them on, and how to stop supporting them.

Nobody had to switch them on, because three Boolean policy keys default to true. `isDesktopExtensionEnabled` enables or disables extensions, `isDesktopExtensionDirectoryEnabled` enables extension directory access, and `isLocalDevMcpEnabled` enables local MCP (Model Context Protocol) servers. An administrator on a Team or Enterprise plan can set any of them to false, which is a DWord 0 on Windows:

```powershell
Set-ItemProperty -Path "HKLM:\SOFTWARE\Policies\Claude" -Name "isLocalDevMcpEnabled" -Value 0 -Type DWord
```

On the Enterprise plan, all three are also available in Organization settings (beta, Claude Desktop 4.29.0 or later). If he wants to use the in-app allowlist, the two extension keys must not be "false", since machine policy overrides that allowlist.